Keeping a tool's schema next to the code that implements it is how the PHP SDK for the Claude API organizes tools for its beta tool runner, which executes them automatically. The schema is spelled out as a nested array with a name, a description and an input schema, and the implementation is a closure from an input array to a string. One object holds both: `BetaRunnableTool`, in the `Anthropic\Lib\Tools` namespace.

```php
$getWeather = new BetaRunnableTool(
    definition: [
        'name' => 'get_weather',
        'description' => 'Get the current weather in a given location.',
        'input_schema' => [
            'type' => 'object',
            'properties' => [
                'location' => ['type' => 'string'],
            ],
            'required' => ['location'],
        ],
    ],
    run: fn (array $input): string => json_encode(['condition' => 'Sunny']),
);
```